"Who added `acme/fleet-core`?" asked the ops lead at a bike-rental company. An alert had fired because a new name showed up among the repositories Claude can use in Slack, while `acme/bikes` had vanished. Nobody had edited Claude's access.

A rename on GitHub produces exactly this. The alert reads from Get Bundle Repositories in the Claude Tag API, a beta for Claude Enterprise organizations only. That call lists the repositories of a Bundle, the unit of access attached to a Slack channel or workspace. Its entries carry whatever names GitHub has at the moment of the request. Renaming a repository changes its entry, and renaming the GitHub organization changes entries too, even though the Bundle was never updated. Before treating a swapped name as new access, the alert should check whether the repository or organization was renamed.